Getting a code change submitted starts with a fork of the repository, where the contributor makes the edit, confirms that local tests pass and commits with clear messages. The pull request follows, along with answers to whatever default questions its interface presents. Work continues after submission, since the contributor is expected to watch for failures reported by automated continuous integration (CI) and to remain part of the conversation. That six-step sequence is the one set by the contributing guidelines for Anthropic's Prompt Engineering Interactive Tutorial, Bedrock edition.